After a round of interviews, a product manager holds a page of notes on what each group of people cares about. She wants a model to assess every group separately and wonders how to write the notes down for a script.

The stakeholder example in the Claude Cookbook notebook "Basic workflows" (December 19, 2024) shows a simple shape. It passes four inputs to the Python helper `parallel(prompt, inputs)`, which sends one prompt with each input as concurrent LLM calls. Every input is a multi-line string holding the group name and three bulleted concerns.

```python
stakeholders = [
    """Customers:
    - Price sensitive
    - Want better tech
    - Environmental concerns""",
    """Employees:
    - Job security worries
    - Need new skills
    - Want clear direction""",
    """Investors:
    - Expect growth
    - Want cost control
    - Risk concerns""",
    """Suppliers:
    - Capacity constraints
    - Price pressures
    - Tech transitions""",
]
```

Her interview notes can follow the same layout. The notebook offers this as sample code that demonstrates a concept, not as production code.